Looking at the page for `legal-contracts`, Juma Nnamdi sees two bundles that nobody added to that channel, and he wants to change them.

They come from Claude Tag channel rules, which attach bundles of access to Slack channels by name pattern. A channel's page lists rule-attached bundles as rows in its **Claude's access** table, next to the bundles added to the channel directly. The channel itself takes no rules, so the way to change which bundles a rule attaches is to edit the rule, which needs an Owner of the Claude organization.

Two rows from two rules is normal. A rule for all workspaces and a rule on the channel's workspace apply together, so `legal-contracts` receives bundles from both. Juma can open each rule from its row on the **Channels** tab.